**What's the dated snapshot ID for Claude Haiku 5.5 on the Claude API?**

*I always pin `claude-haiku-4-5-20251001` instead of the alias. What date do I append for 5.5?*

No date gets appended. On the Claude API, Claude Haiku 5.5 is identified as `claude-haiku-5-5`. That string is a fixed model ID: it carries no date suffix, and no separate alias exists beside it.

Claude Haiku 4.5 had two names on the Claude API, `claude-haiku-4-5-20251001` and `claude-haiku-4-5`. Whichever of them your code uses, the replacement is the same:

```json
{
  "model": "claude-haiku-5-5",
  "max_tokens": 16000,
  "messages": [{ "role": "user", "content": "..." }]
}
```